**Proxies and a gateway on a declared network**

A Claude apps gateway whose network block is declared in `gatewayInternalNetworks` has to be reached directly when Claude Code checks it at sign-in. If the developer's `HTTP_PROXY` or `HTTPS_PROXY` variable covers the gateway, `/login` fails and says the host is on the declared network, `which Claude Code checks over a direct connection, not through an HTTP proxy`. The variable that exempts the gateway from the proxy is `NO_PROXY`; set it on that machine with the entry given in the error.